**My code-review agent shouldn't search or fetch from the web. Must I drop the whole toolset to stop that?**

No. Keep the toolset and switch off single tools with `configs` entries. In an agent file for `ant apply` (`ant` CLI 1.30.0 or later), list `agent_toolset_20260401` under `tools` and set `enabled: false` for `web_search` and `web_fetch`. This is `agents/reviewer.md`:

```markdown
---
name: Code reviewer
model: claude-opus-5-6
tools:
  - type: agent_toolset_20260401
    configs:
      - name: web_search
        enabled: false
      - name: web_fetch
        enabled: false
skills:
  - ../skills/pr-summary
---

You review pull requests for correctness, security, and readability.
```

The `skills` list shows how to attach a local skill: write the relative path to its directory, which has a `SKILL.md` at its root. `ant apply` fills in the real Claude API skill ID.